**Line-by-line: reading an organization's batch limits with the Python SDK**

This short program prints the batch rate limits of a Claude Platform organization through the Rate Limits API.

```python
client = anthropic.Anthropic()

for entry in client.organization.rate_limits.list(group_type="batch"):
    models = f" ({', '.join(entry.models)})" if entry.models else ""
    print(f"{entry.group.type}{models}")
    for limit in entry.limits:
        print(f"  {limit.type}: {limit.value}")
```

**`anthropic.Anthropic()`** The default client takes the Admin API key from `ANTHROPIC_API_KEY`. These are Admin API endpoints, so a key scoped to a single workspace won't work.

**`group_type="batch"`** This optional filter keeps only one category of rate limit group. Six values are valid: `model_group`, `batch`, `token_count`, `files`, `skills`, and `web_search`. The workspace list endpoint takes the same parameter. Three of the six never yield entries: swap in `token_count`, `files`, or `skills` and the call succeeds but the loop body never runs, because neither list endpoint returns limits for the Token Counting API, the Files API, or the Skills API.

**`for entry in ...`** Iterating the result fetches further pages as needed. Underneath, paging is opt-in. A request with no `limit` parameter gets all remaining entries and a `next_page` of `null`. A request whose `limit` (1 to 1,000) truncates the list gets a cursor in `next_page`, which goes back as `page` alongside the same filters. Code that calls the HTTP endpoint directly has to loop on `next_page` itself.

**`if entry.models else ""`** The `models` field can be null, as it is on batch entries, and joining `None` would raise an exception. The guard also lets the same loop print model names if the filter changes to `model_group`.

**`entry.group.type` and `entry.limits`** The first names the group's category. The second holds one item per limiter type, each with a `type` and a `value`.